**Does the Cookbook tool evaluation loop tell me how often each tool got called and how slow it was?**

It tracks both. In the Claude Cookbook "Tool evaluation" notebook (Python, September 10, 2025), the function `agent_loop` reads `time.time()` before and after every tool call and stores the results in a dictionary keyed by tool name:

```python
tool_metrics = {}  # {tool_name: {"count": N, "durations": [X1, X2, ...]}}
```

Each call adds one to that tool's `count` and appends the elapsed time to its `durations` list. When the loop finishes, `agent_loop` returns a pair: the text of the first block in the final response that has a `text` attribute (or `None` if there is no such block), and the `tool_metrics` dictionary.